`result.result.message` is the model's reply on a `"succeeded"` result from Claude's Message Batches API. Its `content` is a list of blocks rather than a single string. To read the text with the TypeScript SDK, loop over `result.result.message.content`, keep the blocks where `block.type === "text"`, and take `block.text` from each. This example prints the first 100 characters of every text block.

```typescript
for await (const result of await client.messages.batches.results(
  messageBatch.id,
)) {
  if (result.result.type === "succeeded") {
    for (const block of result.result.message.content) {
      if (block.type === "text") {
        console.log(`[${result.custom_id}] ${block.text.slice(0, 100)}`);
      }
    }
  }
}
```